# Self-test: files and sessions in Claude Managed Agents

These exercises use the Python SDK and Claude Managed Agents, which is in beta.

**1. Two calls below use `client.beta.files` and `client.files`. Is one of them a typo?**

```python
files = client.beta.files.list(
    scope_id="sesn_abc123",
    betas=["managed-agents-2026-04-01"],
)
content = client.files.download(files.data[0].id)
content.write_to_file("output.txt")
```

*Answer:* Neither is. Listing a session's files goes through the beta namespace and passes the beta header. Download and upload both live on `client.files`.

**2. The agent wrote a chart to `/mnt/session/outputs/`, yet that list does not show it. What next?**

*Answer:* Pause briefly and repeat the list call. After the chart shows up, it is safe to download, because appearing in the list means that the upload is complete.

**3. You uploaded `file` after `session` was created. Write the call that hands it to the agent, and the call that shows what is attached.**

*Answer:*

```python
client.beta.sessions.resources.add(session.id, type="file", file_id=file.id)

listed = client.beta.sessions.resources.list(session.id)
```

The second call corresponds to `GET /v1/sessions/{session_id}/resources`, and `listed.data` holds entries that each expose `id` and `type`.

**4. True or false: a session's transcript vanishes when the work is done, so zero data retention (ZDR) applies.**

*Answer:* False. Sessions hold state, and transcripts are kept until you delete them, so Managed Agents is not ZDR-eligible. Self-hosted Managed Agents under Legacy ZDR is the only exception.